**Q: P, R, O, M in the k12-teacher-skills rubric CSVs. What do the letters mean?**

They are the four values of the `Bucket` field, which gives each criterion's top-level category in the evaluation rubrics of the GitHub repository anthropics/k12-teacher-skills. `P` stands for Pedagogy, `R` for Rigor, `O` for Output/Formatting and `M` for Model Scaffolding. All criteria fall into one of these four buckets. According to the evals README, the buckets reflect two paired goals: quality, meaning strong pedagogy and appropriate rigor, and usability, meaning formatting and scaffolding that a real teacher can actually use. Pedagogy criteria evaluate instructional design, while Rigor criteria evaluate whether the output maintains grade-level cognitive demand.